An invoice issued by mistake, created twice or no longer wanted has to be cancelled in GoHighLevel. The Invoices & Payments for GoHighLevel plugin from MakeBox first identifies the exact invoice and spells out the consequences, then voids it. Requests to cancel, delete, remove or take back an invoice are the cue for this skill, which is named `void-invoice`.